**A workflow agent's geography can block a save**

Saving a lead agent in Claude Managed Agents (beta) can return a 400 validation error even when the lead and all of its subagents pin the same inference geography. An agent listed for workflows counts as well, so one that pins a different geography, or none at all, breaks the rule. Only two arrangements pass: every agent pins the same geography, or no agent pins one. The same test runs again if a session-create override alters a pin. The field to inspect on each agent definition is `inference_geo`, inside `model`.